The workspace picker is a control in the Claude Console sidebar that switches the Console from one Claude Platform workspace to another. To use it, first open a page that belongs to a workspace. The Files page at `platform.claude.com/files` is one such page. With that page open, choose the workspace you want from the picker in the sidebar.